Half a paragraph from a declined Claude API request should be discarded and replaced with the response's explanation or wording the app supplies. That is only possible if the code looks at `stop_reason` ahead of the content. To get an actual answer afterward, the app needs a method of retrying with a different model, as a repeat attempt on the first one usually ends in another decline. Together these two steps make up refusal handling, the response to a safety classifier's decline.